**Q: Under WSL 2, an empty file appeared on `/mnt/c` after srt wrapped a command I never even ran. Why?**

On a Windows drive under WSL 2 (`/mnt/c`, a 9p mount), the Windows ACL decides what can be created and Linux is told nothing of it, so every folder looks writable. There, and only there, Anthropic Sandbox Runtime (srt) creates the mount point for an absent `denyWrite` path itself while wrapping the command, rather than leaving it to bubblewrap at run time. That empty placeholder stays on the drive from the wrap onward, even for a command that never runs, until `cleanupAfterCommand()` or `reset()`. In a folder that takes subfolders but no files, such as `C:\`, a file deny is covered by an empty directory.